A garden center owner plans to give every lapsed customer the same coupon, from the landscaping firm that left a harsh review to the person who bought one trowel. She asks whether a single offer suits them all.

The review-reputation skill in Anthropic's Small Business plugin matches offer strength to segment, describing what usually works:

- **High value, left a bad review:** a personal call with no offer up front, because the apology is the offer.
- **High value, no complaint:** a note from the owner naming the last job.
- **Mid value, seasonal business:** a timely reminder, with no discount needed.
- **Low value, one-time buyer:** a single low-cost offer, then stop.

By that guidance the landscaping firm gets a phone call and an apology, her mid-value spring regulars get a reminder, and only the trowel buyer gets something like the coupon, provided she has confirmed she can honor it.